**Is `deniedModels` a complete block across our Claude setup?**

*I denied Opus in Claude Desktop on third-party (3P), so I'm treating it as blocked everywhere our staff use Claude. Correct?*

Not everywhere. `deniedModels` removes models from the Claude Desktop picker and stops chats, tasks, and Code sessions from starting on them, but three places fall outside its reach:

* the Claude add-in for Microsoft 365
* Claude Code when it runs in a terminal
* subagents on an SSH host where a launcher starts Claude Code

An entry in the list doesn't turn the model off in any of those three.